An office manager at a small architecture firm keeps vendor quotes, meeting notes, and budget sheets scattered across a dozen folders. Whenever she wants help from an AI, she copies text into a chat window, reads the reply, and pastes the useful parts back into her documents by hand. The copying takes nearly as long as doing the job herself.

Claude Cowork fits this situation because it is Claude working directly with a person's files, folders, and apps. In Cowork, Claude reads the material, edits it, and produces real outputs. The office manager sets up a working folder that holds the quotes and notes, describes the comparison document she needs, and lets Claude work on those files directly. She then reviews the deliverable that Claude produced.